Marta has used Claude Code on her agency's web projects for a few months and knows the basics well. What she wants now is a guide to removing the small frictions: running the formatter by hand after each file write, approving the same test command again, pasting project notes into every first message.

Anthropic's article "Claude Code power user customization: How to configure hooks", dated December 11, 2025, was written for readers like her. It covers advanced configuration for developers already familiar with Claude Code basics. Its subject is hooks, triggers that fire before or after certain actions and run custom logic, scripts and commands. The article sets out to teach four things: the eight hook types, when to use each one, how to configure them, and how to debug them when things go wrong.